# Questions about starting over on Claude message threads

A message thread (beta, on the Claude Messages API) is a server-held conversation. A create request sends the full history, and continue requests append to it. Some goals require a new create request.

**Can I shorten the history of an existing thread?**
No. Threads are append-only. Start a new thread whose create request carries your summary as a normal message, plus `system` and `tools`. Writing the summary yourself requires no additional beta header and is available wherever threads are, on any supported model.

**Can the API summarize for me?**
It can at a token threshold. Threads take one form of the `compact_20260112` edit on three platforms: the Claude API, Claude Platform on AWS, and Claude in Microsoft Foundry. Threads do not support compaction on demand.

**A fallback model answered. What does the new create request contain?**
Server-side fallback, available with threads on the Claude API, marks such a response with a `fallback_message` entry in `usage.iterations`. Send the entire conversation, the fallback model's response, and your next message, and retain the `server-side-fallback-2026-07-01` beta header. Check the reply the same way as any other, and continue from its `id` when it shows no refusal, no `schema_enforcement_failed`, and no `fallback_message` entry.

**How do I get a stored thread immediately after that?**
Create it on the fallback model. Take `model` from the `fallback_message` entry and drop `fallbacks`. The thread is saved straight away and stays with that model. Review your other parameters first, because the fallback attempt may have run under different settings, and the API might refuse values reused from your original request.